The portfolio-rebalance-review skill, in Anthropic's Claude for Financial Advisors plugin, specifies how Claude replies once the advisor names which of several connected platforms is a household's book of record. The reply opens, before any call to that platform, with an offer of text to paste into **Settings → General → Instructions for Claude**:

> For the [household] household, treat [system] as the book of record for portfolio holdings and performance. Don't ask me to choose again for this household.

The skill notes that Claude can't write those settings, so it must never offer to save the text itself or say that it has.